A home builder paid dozens of outside firms last year and needs to separate the service providers who may need a tax form from everyone else. In QuickBooks year-end mode, the tax-season-organizer skill in Anthropic's small-business plugin pulls all bill payments and checks to vendors for the full tax year, January 1 to December 31. It keeps vendors whose type is "1099 eligible", if the user has tagged them, or whose category is consulting, contract labor, subcontractor, freelance, design, legal, accounting, marketing or staffing. For each vendor it captures the name (the legal name if available), the EIN or SSN from the vendor profile, which indicates a W-9 on file, total payments for the year, payment dates and amounts for cross-reference, and the vendor type or 1099 eligibility flag.